A real estate assistant stores chat history and replays it on each turn. To record which listings informed an earlier reply, the developer tucks the retrieved listings into the assistant's side of the transcript. The Claude API rejects the next request.

The listings are `search_result` blocks, content blocks that hold your own text with a `source` and `title` for Claude to cite. They are valid only in user messages, and an assistant message that includes one is rejected.

Two placements work in the Messages API. Pre-fetched listings go straight into the `content` of a message with `"role": "user"`. Listings found by a custom tool go inside a `tool_result` block, which itself belongs to a user message that follows the assistant's `tool_use` call. When rebuilding the history, the developer moves each listing to one of those spots and keeps assistant turns free of search results.